**I've used Claude Code for a while, so I set `ANTHROPIC_MODEL` under `env:` to choose the model for the Claude Security GitHub Action. That works, correct?**

It doesn't, because the action does not read `ANTHROPIC_MODEL` from `env:`. Use the `model` input, which takes an alias or a full model name.

On a cloud provider, give the full name, or give an alias whose full name is supplied by `default_opus_model` or `default_sonnet_model`. On Amazon Bedrock, for example:

```yaml
        with:
          use_bedrock: "true"
          model: opus
          default_sonnet_model: us.anthropic.claude-sonnet-5
          default_opus_model: us.anthropic.claude-opus-4-8
```

Two further rules apply. The model you choose must support auto mode, and the value of `model` should be built only from text that people with write access choose.